Halfway through a session, a data-cleaning assistant removes the file-upload tool from its request, since the spreadsheet is already loaded. The first turns on Claude Sonnet 5.6 succeed. The turn after the removal returns a 400 error saying a block is "bound to a different conversation," although the user never left the chat.

The error comes from the prefix check. Whenever a `thinking` block (the record of the model's reasoning from an earlier response) is sent back to Claude Sonnet 5.6, the API verifies that nothing before it has changed. That covers the system prompt, the tools and every earlier message. Removing a tool definition counts as a change, and by default a failed check produces this 400 error.

The developer makes the conversation append-only. Each request repeats the same system prompt, the same tools and the same earlier messages, and adds new messages only at the end.